**New to this. A bug report just landed in our channel. What do I type to get Claude Tag working on it?**

Reply inside the bug report's thread and cover three things: ask Claude to reproduce and fix the bug, name the repository, and say when to stop. For example:

```
@Claude please reproduce and fix this bug in our exports repository. Stop once a draft PR is open and CI passes.
```

The stopping point tells Claude when the fix counts as finished. An open draft pull request with passing CI (your automated checks) is a good one to use. This assumes that Claude Tag is already in the channel and that the repository is connected.